To get a strict Claude API tool definition in Java without writing JSON by hand, a developer can let the Java SDK's tool runner (beta) build it. Suppose the goal is two properties of `"type": "number"`, `"required": ["a", "b"]`, `"additionalProperties": false` and `"strict": true` on the tool. The SDK produces exactly that output from the annotated fields of the input class below, which is the class handed to `BetaRunnableTool.of`.

```java
@JsonClassDescription("Add two numbers together")
static class CalculateSum {
    @JsonPropertyDescription("First number")
    public double a;

    @JsonPropertyDescription("Second number")
    public double b;
}
```